**I run the gateway and noticed a `safeguards` field and an extra beta value on some requests from Claude Desktop. What's in there, and which requests have it?**

Those come from server-side Auto mode checks. While `inferenceGatewayAutoModeServerChecks` is on in Claude Desktop on third-party (3P), two kinds of request carry an `anthropic-beta` value and `safeguards`: Auto requests, and Manual requests from the Claude tab. The `safeguards` field holds session details such as rules, folder paths and a user name, which are sent so that the provider can check risky actions.

The set of requests can grow. Once Anthropic ends its built-in check of risky actions, other modes can send both items too, for browser actions, wherever Auto mode is allowed. The key itself is deprecated in favor of **Allow Auto mode**.